**What Terraform can read about each service account**

Ten read-only String values describe each service account that the Anthropic Terraform provider lists. Three identify or describe it (`id`, `name`, `description`), and one gives its role (`organization_role`). The other six come in pairs that record when something happened and who did it: `created_at` with `created_by_actor_id`, `updated_at` with `updated_by_actor_id`, and `archived_at` with `archived_by_actor_id`. Together they form the nested schema of the `items` list in the `anthropic_service_accounts` data source.